**Cowork in the cloud transcripts default to 6 years in the Compliance API, same as the desktop ones, right?**

No. The 6-year default belongs to local session transcripts, which come from sessions on users' own machines in apps such as Cowork and Claude Code. Transcripts from Cowork in the cloud fall in a separate category that Anthropic's Compliance API calls remote session transcripts, along with transcripts from Claude Tag. Remote session transcripts have no default retention period.

Because Cowork appears in both categories, the app name alone doesn't tell you the rule. Check where the session ran: on a user's machine it is local, and in the cloud it is remote.